**The `region` argument of Python's `AnthropicVertex` for multi-region use**

`region` accepts a multi-region identifier when an `AnthropicVertex` client is built for Claude Models on Google Cloud (Google managed). The class is imported from the `anthropic` package, installed with `pip install -U "anthropic[vertex]"`. Setting `"us"` points the Python client at the United States multi-region endpoint, and replacing it with `"eu"` points it at the European Union one.

```python
from anthropic import AnthropicVertex

client = AnthropicVertex(project_id="MY_PROJECT_ID", region="us")
```